**If a digest passes cosign, isn't that proof I have the current MCP tunnel release?**

It isn't. Older releases were signed too, so they pass the same signature check. For that reason, don't look up values in the registry when you upgrade a Claude Enterprise MCP tunnel. Copy the chart version and all three digests (the chart, `tunnel-gateway` and `tunnel-client`) from the MCP tunnel releases page. Every digest begins with `sha256:`, and these values fill the placeholders in the verification command and in later steps.

That page is also where to look if the signing identity ever changes: it publishes the new value to pass to cosign's `--certificate-identity-regexp` flag.